**Thinking titles (beta) as a stand-in for streamed summaries**

Thinking titles, in beta, are one replacement for thinking summaries in an interface that used to stream them. The need arises because Claude Opus 5.6 delivers each thinking summary only once its reasoning has ended. Showing progress in some other way also works. Separately, applications that go through LiteLLM, or through any client that waits for text, should raise their timeout when calling Claude Opus 5.6.